A game studio runs a story engine on the Claude API. It has a huge cached system prompt full of world lore, a hand-written routine that decides when to resend a refused scene to another model, and players who dislike seeing a half-written scene replaced with a new one.

Each of those traits is a reason to use fallback credit, a beta Messages API feature in which a refusal returns a token that makes the retry cheaper. It fits when you write the retry yourself, when you cache long conversations or system prompts, or when the second model should pick up the answer where it stopped.

Send `fallback-credit-2026-07-01` on both requests and pass the token from `stop_details` as `fallback_credit_token` on the retry. If `fallback_has_prefill_claim` is `true`, append the refused `content` as a final assistant message so that the fallback model continues the scene.